Once acceptance criteria have been approved, a user may ask a coding agent to add, write or generate browser, UI or end-to-end tests for them. The Kane CLI Agent Tests plugin has a skill intended for that request alone, and it follows the framework already present in the repo: a Playwright project gets idiomatic Playwright, and a Cypress project gets Cypress. That skill is called `kane-write-e2e`.